**Cutting N model round trips to 1**

Querying five sales regions one at a time costs five trips through the model and puts raw rows in its context. On the Claude API, a supported model like `claude-opus-5-6` can reduce that to a single model round trip by writing a script that queries each region, totals the rows inside the code execution container, and hands back only the conclusion, using fewer tokens. The technique is batch processing with loops, part of programmatic tool calling, and it depends on code execution tool version `code_execution_20260120` or newer.